**Every Monday I open our BI tool, copy the same metric, and use it in my work. Finance has a Tableau view and sales ops uses Looker, too. Could Claude take this over?**

Yes, internal dashboards are a good fit for Claude in Chrome, which lets Claude read, click and navigate websites in the Chrome browser. A finance team's Tableau view, a sales ops Looker dashboard, or another BI tool holding your weekly metric all qualify. Claude can pull the numbers, download them to your computer, and use them as context for tasks in Claude Cowork. If the dashboard requires authentication, log in once in your browser beforehand. Claude can't sign in for you and uses the session you have already authenticated.